The organization setup wizard in Claude for Government is a guided tool for organization owners. It serves an owner who is setting up a newly created organization, and also one who is returning to finish setup later. The organization exists before the wizard comes into play: a tenant administrator creates it and names its primary owner. Even then, a few items still need to be in place before the team can use Claude, and the wizard takes the owner through them.